**Got a `user_profile.program_status_updated` event, fetched the profile, and nothing in `programs.efs` was different. Did we race something or is our handler broken?**

That result alone doesn't point to a bug. The event says only that a customer's Enterprise Frontier Safeguards (EFS) status might have changed, and a platform can receive one with no visible change in `programs.efs` (`Programs.Efs` in C# and Go).

The related case is several events for a single change, each with a different top-level `id`, so matching on `id` won't collapse them. One approach handles both: on every event, retrieve the profile named in `data.user_profile_id` with `GET /v1/user_profiles/{id}`, compare `programs.efs` with your stored copy, and act only when something differs.